**How Claude Sonnet 5.6 uses the writing speed note in estimates**

The writing speed note, which the Claude API adds to the system prompt, gives Claude Sonnet 5.6 its approximate writing speed, and the model bases rough time estimates on it. For a task that you assign, the estimate usually assumes that the model itself is doing the work. Plans from Claude Sonnet 5.6 might also omit timelines and waiting periods, such as those for a rollout. When a timeline matters, request one directly and state who will carry out the work.